**Will be refused** is a label in the Claude plugin directory's validation report, which the developer portal produces when you select **Validate**. It marks a finding whose result is "Refused after you submit". The form still lets you submit the plugin with this finding. However, the scan, the check that runs after submission, refuses the version until you fix the problem or win an appeal.